Noor wrote a small code-review plugin for her five teammates and wonders whether they still use it. She isn't an administrator, and asking people from memory gets her shrugs.

Claude Code doesn't report plugin usage back to authors, but each user's own Claude Code shows whether that user still uses a plugin. Noor can ask each teammate to look in any of four places:

- the `/plugin` panel
- `/skill-doctor`
- `/doctor`
- `/usage`

All four are commands that the user runs at the Claude Code prompt, in a session on their own machine. They are not shell commands, unlike `claude plugin details`, which measures cost. Usage is recorded on the machine of each person who installed the plugin, so running these commands on Noor's laptop shows only her own use, and each teammate has to run them and tell her the result.